**Pre-launch checklist for unattended Claude Managed Agents sessions**

Work through these items before letting an agent run with nobody watching.

- **A budget is set on each session that needs a spending limit.** A budget is a cap on consumed list cost that the platform checks ahead of every model request, pausing the session with `stop_reason: budget_reached` instead of overspending. Rely on it in place of client code that watches usage and sends `user.interrupt`.
- **The budget amount was entered in cents.** An amount of "500" is $5, so a value typed as if it were dollars yields a cap one hundredth of the intended size.
- **The cost monitor reads from a place that has session totals.** Three places qualify: the `session.usage` event in the session stream, the same event in the events list, and the `usage` field of the session object. A monitor attached only to a child thread's stream will never receive `session.usage`.
- **The parser expects the right shapes.** `session.usage` gives cumulative token totals, not increments, so successive snapshots must not be added together. `list_cost` is an `{amount, currency}` object rounded to the nearest cent. The `budget` echo is present only for sessions that have a budget.
- **No teardown step removes finished sessions.** A session left in place can be inspected afterward in the Console session viewer, which makes it the debugging record for a run that no one observed. Deleting it removes that record permanently, so deletion waits for an explicit request from the user.